The `thinking.type` field on the Claude Messages API can be given a new value during a conversation, for example to turn thinking off on a model that accepts an off value. Make that switch between turns. A tool loop that is still running is the wrong moment for it. Even a correctly timed switch has a caching consequence: messages that were cached miss the cache once the value changes.